Samir wants the research team at his consultancy to have a wider choice of Claude models than the front-desk staff, and he has been asking people informally to stick to certain ones. His organization is on a Claude Enterprise plan, where custom roles can enforce this.

In Organization settings > Roles, the role editor has a Models tab. There he chooses which Claude models the role can use and the maximum effort level members can select on each one. The same tab holds the role's default model and default effort level. These settings affect members whose role is set to "Custom."

The organization-level model setting is the ceiling. A role can't grant a model that is disabled at the organization level, so any model meant for the researchers must be enabled for the organization first. Haiku models are always available and can't be disabled.